"Wrong domain or ID" names a fixable mistake in a Claude Enterprise MCP tunnel, which connects private Model Context Protocol (MCP) servers to claude.ai as custom connectors. Every tunnel has a tunnel domain, for example `abc123.tunnel.anthropic.com`. When setup has stored an incorrect domain or an incorrect ID, the remedy is to correct the value that it stored.